**Design note: what to settle before linking an internal organization for EFS**

*Scope.* A company that offers Enterprise Frontier Safeguards (EFS, in beta) to its customers can link an internal organization, the separate one for its staff's use of Claude, to the organization that carries customers' traffic. Several choices around that link are permanent or can block it.

*The link is irreversible.* This holds for a newly created internal organization and for an existing one that gets linked. Once the link exists, changes in the Verification Portal (portal.anthropic.com) can be made only by a person who is an admin of all the linked organizations.

*Admin coverage comes first.* Making the link requires admin rights in the customer-traffic organization and in every organization linked to it. An admin of the internal organization alone has to ask an admin of both, even if customers already have EFS. After the link is made, the internal admin can handle EFS setup in the Claude Console.

*The unlinked organization should be left alone.* Before linking, three actions can each block the link: using the internal organization to open the Verification Portal, using it to accept terms, and requesting zero data retention (ZDR) for it.

*HIPAA readiness stays off.* Turning it on can't be reversed, and an organization with it on can't get EFS.

*Cyber Verification Program plans need a conversation.* Linking can rule out some of that program's access levels. A company that intends to apply for one should ask its Anthropic account team before it links.